`contact_center_report:read:admin`, a classic Zoom OAuth scope described as "View all contact center report information", includes several APIs about engagements in Zoom Contact Center. Among them are List engagements, Get an engagement and Get an engagement's events. The scope is also associated with List historical engagement log data and List historical Zoom Phone to Contact Center call journey data. These associations come from `classic-scopes.md`, the OAuth reference in the Zoom plugin of the anthropics/knowledge-work-plugins repository.